**Briefing for Legal Leadership: The Product Counsel Plugin**

**What it is.** The Product Counsel Plugin (`product-legal`) is one of the plugins in Anthropic's claude-for-legal GitHub repository. It supports launch review, marketing claims review, feature risk assessment and quick "is this a problem?" triage. Its judgments rest on a risk calibration drawn from the company's actual launch review history, so they reflect what stops a launch at that particular company and not a generic standard.

**Who uses it.** Four roles are intended:

- Product counsel run launch reviews and feature risk assessments, and maintain the calibration.
- Product managers use the "is this a problem?" triage on a self-serve basis.
- Marketing uses claims review before ship.
- The GC (general counsel) or legal leadership uses feature risk assessments for escalated items.

**What runs unprompted.** The plugin's commands act only when someone invokes them, but it also includes a scheduled agent named launch-watcher. By default the agent runs daily. It watches the launch tracker (Jira/Linear) for upcoming launches that likely need legal review, filtering tickets that have launch dates in the next 30 days according to the calibration table.

**The main dependency.** The plugin's README warns that the calibration table is central, and that a wrong table makes every review wrong. Its advice is to re-run setup when the company's risk posture changes. The triggers it lists are a new regulator, a new consent decree and a new GC, so a change at the head of the legal department is itself a reason to run setup again.